Spreadsheets that an agent produced last month are still sitting inside old sessions at a coffee wholesaler. The company has since moved its agents from plain containers to a more isolated runtime, and an engineer is about to clear out everything that predates the move.

Clearing them out is the right step, but the order matters. In self-hosted Claude Managed Agents on Kubernetes, a move from `runc` (the standard container runtime) to gVisor or Kata leaves earlier sessions where they were: they still run under `runc`, where agents' commands share the node's kernel. Archiving those sessions is how to end them.

Archiving also deletes each session's `/workspace` volume. The engineer therefore works in two steps:

1. Copy out the spreadsheets and any other files that are still needed.
2. Archive the sessions.